`/setup` and `/status` are two commands in the Adspirer Social Ads plugin for Claude. The `/setup` command connects Meta Ads (Facebook and Instagram) and TikTok Ads to Adspirer, lets the user choose the accounts to work on, and gives a first look at what is running. The `/status` command shows which Meta and TikTok ad accounts are connected and active, and how much of the plan's usage is left.